A brewery's demand forecasting tool stalls partway through a seasonal spreadsheet. The operator types a correction and sees a 400, queues the next job and sees another 400, then presses Stop, which returns cleanly while nothing changes.

All three symptoms point to a Claude Managed Agents (beta) session that is paused at its budget, the state reported as `budget_reached`. The spreadsheet job is an outcome: a goal sent as `user.define_outcome` and graded against a rubric. A session in this pause accepts only what the platform calls settle events, and the operator's actions fare as follows:

| Event sent at `budget_reached` | Effect |
|---|---|
| steering `user.message` | 400 |
| chained `user.define_outcome` | 400 |
| `user.interrupt` | accepted and ignored; the outcome stays active |

The tool should check for `budget_reached` and disable those three controls, so that a clean response to Stop isn't displayed as a cancellation.